**Flashcards: Enterprise Frontier Safeguards for customer traffic**

These cards cover Enterprise Frontier Safeguards (EFS) as offered by a company that serves Claude to its own customers. EFS places safety data in a bucket that the company or its customer holds.

**Q: What is the release status, and does every model work?**
A: It is in beta, and only select models are supported.

**Q: Which environment do the guide's main setup steps target?**
A: Claude Platform.

**Q: Which two environments share the "Setup on other platforms" steps?**
A: Claude Platform on AWS and Claude Models on Google Cloud (Anthropic managed).

**Q: Which two have steps of their own?**
A: Amazon Bedrock has one set, and Claude Models on Google Cloud (Google managed) has another.

**Q: The company runs on some other platform where EFS can be offered. Whom does it contact?**
A: The account team at its cloud provider.

**Q: What does the organization setup cover, and how often is it repeated?**
A: It covers terms, bucket and workspaces. It happens a single time, at the start of whichever path the company takes.

**Q: What determines the rest of the path?**
A: Two answers do. The first is whether the offering is promptable, meaning end users can send open-ended prompts and get open-ended output. The second is who holds the key and bucket.

**Q: What does ending EFS for one customer cover?**
A: It covers moving that customer's traffic, removing the mark that identifies the customer as eligible, or deleting the customer's user profile, the API record that separates that customer's requests from everyone else's.